Two pieces of information are worth pulling from each successful entry of a Claude API Message Batch: what the reply says and why it stopped. The second matters because refused replies and cut-off replies are reported with the same `:succeeded` type as complete ones. In the Claude Ruby SDK both live on `result.message`, where `result` is `entry.result`. The text is assembled from the `:text` blocks in `content`, and the reason is `stop_reason`.

```ruby
message = entry.result.message
text = message.content.filter_map { |block| block.text if block.type == :text }.join
reason = message.stop_reason
```